**Charges that seem to belong to nobody**

While preparing a chargeback sheet for her engineering departments, Ingrid notices that some Claude API cost rows have no workspace at all. She has been moving them to an "unknown" tab and suspects a broken export. The export is fine. Her sheet is built from the `cost_report` endpoint of Anthropic's Usage & Cost Admin API, grouped with `"group_by[]": ["workspace_id", "description"]`. In those results, `workspace_id` is null for the default workspace, so the unlabelled rows are spending in the organization's default workspace. A JSON null becomes `None` in Python, and her script can replace it with a readable label of her choosing before writing the row:

```python
workspace = result.get("workspace_id") or "default workspace"
```

In that line, `result` is one entry in the `results` list of a time bucket from the response's `data` array.